**`sources.model.slack_channel` on the Claude Tag workspace resource: what's inside?**

A single read-only string called `slack_channel_id`. In the Anthropic Terraform provider's `anthropic_beta_claude_tag_slack_workspace` resource, which describes a Slack workspace the organization has connected, that attribute is the channel's identifier, and its value begins with the prefix `slch_`. The `slack_channel` entry has this shape under both the instructions and model settings, so the full attribute paths are:

```text
sources.instructions.slack_channel.slack_channel_id
sources.model.slack_channel.slack_channel_id
```

Keep it distinct from Slack's own channel identifier, which starts with `C` or `G` and appears as `channel_id` under `slack_grid_channel.slack`.